A coding-tutor product trims its Claude conversations whenever a student finishes a lesson, using compaction on demand to shrink the history at a moment the app picks. The team now wants replies to start faster by no longer resending the whole history each turn.

Message threads, a beta feature, stop that resending while a thread lasts and lower time to first token. The tutor's current design conflicts with them, though. Threads do not support compaction on demand, and they do not support most context editing.

One option remains on certain platforms. On the Claude API, Claude Platform on AWS and Claude in Microsoft Foundry, threads accept one form of threshold compaction, where compaction is set off by a token threshold. The team should confirm that it runs on one of those three platforms, then decide whether giving up its end-of-lesson compaction is worth the faster start.